`inference` is the Claude apps gateway audit event that records which upstream served a request and the response status. It also includes any `upstream_request_id` or `upstream_cloud_request_id`, which are identifiers to quote to the upstream's support. Each identifier has a version requirement on the gateway server: Claude Code v2.1.295 or later for `upstream_request_id`, and v2.1.311 or later for `upstream_cloud_request_id`.